When a user relaxes a web tool in Claude Desktop on third-party (3P) and an open Code session keeps the old behavior, the cause may be work still running there, for instance a command in the background. The looser **Web search** or **Web fetch** setting is held until that work is over, and on versions before 20.10192.0 it is held until the session starts again. Tightening a setting involves no such delay in Code. The Claude tab treats both directions alike, picking up the new value with the next message in an open chat or task.